**One chance to get back a missing token pair**

To let an app recover when a refresh response never arrives, `auth.claude.com` accepts a replaced Linked billing refresh token one more time, provided it comes within 30 seconds. The undelivered pair is revoked and a new access token and refresh token are issued. The allowance in this Claude Platform OAuth beta feature is narrow. Send the token a further time inside the window and the reply is `invalid_grant`. The same error comes on the first try if the token had existed for less than 30 seconds when replaced. Neither ends the connection.